The Claude marketplace listing for Synapse.org, a plugin with search and metadata tools for Synapse scientific data, places compliance on the user. Its wording is: "You remain responsible for compliance with any data use restrictions and Synapse Terms of Service". The listing links those terms at https://www.synapse.org/TrustCenter:TermsOfService.